For Salesforce administration work with Claude, the marketplace on claude.com lists a plugin that is made to be used together with the Cirra AI MCP Server. Among the items bundled with it is a connector called Cirra AI, and the address that this connector reaches is mcp.cirra.ai. The name of this Salesforce admin plugin is Cirra AI Salesforce Admin.